# Questions and Answers About Claude's Effort Setting

**What does effort control in Claude Chat and Cowork?**
It sets how thoroughly Claude works through a task independently before handing back an answer.

**Does a high setting make Claude treat every request as a large job?**
Claude continues to size its work to the problem in front of it. Effort moves that baseline higher or lower.

**Do I have to choose a level before I start?**
Claude arrives with a default effort already set. It is the recommended balance for everyday work, trading thoroughness against speed and usage, and it suits most tasks.

**Why would I change it, then?**
One balance cannot fit every kind of work. The controls exist so that you can put more into the tasks you decide deserve it and less into those that don't.

**Is lowering effort the same as picking a cheaper model?**
These are two separate levers on a task's cost. A model switch alters capability along with cost. Going from a model like Opus to Sonnet, for instance, lowers the price per token (a token is a small unit of text Claude processes) and also lowers capability. An effort change alters cost while the model retains its advanced judgment, reasoning ability and pattern recognition.

**Is effort limited to Chat and Cowork?**
Claude Code has the same setting, and there it is associated with the `/effort` command.